# How to Validate a Zoom Video SDK Flutter App on Two Devices

The partner-built Zoom plugin for Claude, kept in the anthropics/knowledge-work-plugins GitHub repository, gives a minimum realtime media UX checklist for practical two-device validation of a Flutter app that uses the Zoom Video SDK. The steps below pair that checklist with the plugin's remote media rendering pattern, which describes how the app draws its own preview and the video tiles of other participants.

**Step 1: Build the controls and views.** The checklist calls for seven items:

- join / leave session
- local mic mute-unmute
- local video on-off
- camera switch
- speaker toggle
- remote participant video tiles
- an event log panel with timestamps

**Step 2: Render on join.** When the app joins a session, have it fetch the current users and render the local preview together with the remote tiles. If the first device is already in the session, the second device learns of it through this fetch.

**Step 3: React to arrivals and departures.** On `onUserJoin` and `onUserLeave`, refresh the participant list and rerender. Join and leave from one device while watching the remote tiles and the timestamped event log on the other.

**Step 4: Use one refresh path.** The plugin recommends keeping one code path for refreshing the participant list, in order to avoid state drift, where the app's record of participants falls out of step. In practice, the handlers for `onUserJoin` and `onUserLeave` call the same refresh routine instead of each keeping a version of its own.